**Exact command to get a public URL for a local MCP App server so Claude can reach it?**

Leave your MCP App server running on its default port, 3001, and open a separate terminal. There, start a `cloudflared` tunnel, which passes traffic from the internet through to your machine:

```bash
npx cloudflared tunnel --url http://localhost:3001
```

The command generates a URL. Copy it and append `/mcp`, since that is the path where the server exposes its MCP endpoint. The result looks like this:

```
https://random-name.trycloudflare.com/mcp
```

Note that the tunnel command takes `http://localhost:3001` without the path, and `/mcp` goes on the generated address afterward. That full address is what you add as a custom connector in Claude, which supports MCP Apps on the web and in Claude Desktop.